**Q: Do I have to send my Skill's files with every Claude API request?**

No. A Skill, meaning a folder containing a `SKILL.md` instruction file plus any scripts and resources, is uploaded one time to your workspace. From then on, requests refer to it by its ID.

There are two ways to do the upload. You can upload the Skill directly on the Claude Platform, or you can do it programmatically. In the Anthropic Python SDK the programmatic call is `client.skills.create`, and the object it returns has an `id` attribute. Keep that ID, since it is the value you supply as `skill_id` when attaching the Skill to later `messages.create` calls.